**How the Anthropic TypeScript Vertex SDK took shape, January 2024 to September 2025**

Anthropic's TypeScript SDK repository contains a package, `packages/vertex-sdk`, for calling Claude through Google Vertex. Its client class is `AnthropicVertex`. The package began with version 0.1.0 on 2024-01-23, which added support for Google Vertex. Version 0.2.0 followed on 2024-02-13 and made messages generally available, a change that was flagged as breaking. On 2024-03-19, version 0.3.0 recorded that the Vertex API had left private beta.

Authentication developed in two steps. The same 0.3.0 release let developers override Google auth, and version 0.12.0 (2025-07-03) added support for the `AuthClient` interface to make authentication more flexible.

Tool support also came in two stages, more than a year apart. Tools arrived in version 0.4.0 on 2024-05-30. The `toolRunner` helpers, a client feature, were added in version 0.14.0 on 2025-09-17. A project pinned between those two versions has tools but not the helpers.

Three consecutive minor releases widened the message features. Version 0.5.0 (2024-10-22) introduced `beta.messages.create()`, version 0.6.0 (2024-12-17) brought token counting to Vertex, and version 0.7.0 (2025-02-24) added claude-3.7 together with support for thinking.

| Date | Version | Change |
|---|---|---|
| 2024-01-23 | 0.1.0 | Google Vertex support |
| 2024-02-13 | 0.2.0 | Messages generally available (breaking) |
| 2024-03-19 | 0.3.0 | Out of private beta; Google auth override |
| 2024-05-30 | 0.4.0 | Tools |
| 2024-10-22 | 0.5.0 | `beta.messages.create()` |
| 2024-12-17 | 0.6.0 | Token counting |
| 2025-02-24 | 0.7.0 | claude-3.7 and thinking |
| 2025-07-03 | 0.12.0 | `AuthClient` interface |
| 2025-09-17 | 0.14.0 | `toolRunner` helpers |